**Support reply: "There is no SPIFFE tile in Connect workload"**

Thanks for writing. SPIFFE does work with Workload Identity Federation (WIF), the feature that lets your workload call the Claude API by exchanging an identity provider's JWT for a short-lived Anthropic token. The Connect workload wizard in the Claude Console has dedicated tiles for GitHub Actions, AWS, Google Cloud, Microsoft Entra ID and Kubernetes, each prefilled with an issuer URL pattern and supported match fields. Other standards-compliant providers, SPIFFE and Okta among them, go through **Custom OIDC**.

Before you begin, check that you have the admin role in your Anthropic organization and that your workload is able to get an identity token from your OIDC-capable provider. Anthropic also needs the provider's JWKS, meaning the public keys that verify its JWT signatures. A reachable JWKS endpoint satisfies this. For an air-gapped cluster, a JWKS document that you paste is the alternative.

After you select **Custom OIDC**, the wizard asks for the issuer configuration, the match conditions that incoming JWTs must meet, and names for the service account and federation rule it will create.

Since you mentioned a hosted JWKS endpoint, we suggest selecting **Verify issuer**. This step is optional and creates nothing. It confirms that Anthropic can fetch and parse the JWKS from the URLs you entered, so reachability and configuration errors surface early.

Once the resources are created, the wizard listens for a successful token exchange for 15 minutes, and you trigger that exchange from your workload. You wrote that your deployment may take longer. In that case the issuer, service account and rule are all kept, and you can restart the test from the federation rule's detail page.